**Q: My Claude Code GitHub Action job failed before Claude did anything at all. Is something gating who can start it?**

Yes, and it's worth ruling out first. Before Claude starts, the Claude Code GitHub Action examines the actor who triggered the run with two checks:

1. **Write access:** on issue and pull request events, the triggering user needs write access to the repository.
2. **Human actor:** on every event, a bot is rejected unless it appears in `allowed_bots`.

A rejection by either check makes the run fail. The mode makes no difference: the checks run in interactive mode (no `prompt` input, Claude waits for `@claude`) and in automation mode (a `prompt` input is provided) alike. Look at who or what triggered the failed run and compare it against both rules.